# A conversation about agent identity in Claude Managed Agents

**Engineer:** Our nightly agent sorts every new support ticket through an OAuth-protected MCP server. Whose token should it use?

**Lead:** It doesn't need a person's token. An agent that acts for no single user is the case for a workload authorization grant, or WAG. The agent calls the MCP server as itself rather than as you, and there is no token or secret for us to create, store, or rotate.

**Engineer:** Does that also cover the agent that reads one employee's email?

**Lead:** No. That agent acts for a specific user, so we store that user's token in a vault instead.

**Engineer:** What is WAG built on?

**Lead:** It is part of agent identity in Managed Agents, and it is based on the IETF Workload Authorization Grant draft specification, `draft-carleton-workload-authz-grant`.

**Engineer:** Can I start now?

**Lead:** Only after our organization has access. WAG is in beta on the Claude API and available by request, through the form at claude.com/form/workload-authorization-grants. Requests carry the header `anthropic-beta: managed-agents-2026-04-01`.

**Engineer:** What else has to be in place?

**Lead:** Three things. The MCP server must support WAG, which you confirm in that server's documentation. The agent must declare the server. You also need permission to create vaults and credentials in the workspace where the agents run.

**Engineer:** How is session data handled?

**Lead:** Managed Agents sessions are stateful resources, so transcripts persist until you delete them. The feature is not eligible for zero data retention (ZDR). The one exception is self-hosted Managed Agents under Legacy ZDR.